# Choosing an endpoint for listing MCP tunnels

Anthropic offers two endpoints for working with MCP tunnels, and the right one depends on whether the code is new or already running.

**Writing a new integration.** Use `/v1/tunnels` on the Claude API. Requests to it send the header `anthropic-beta: mcp-tunnels-2026-06-22` and authenticate with a WIF token that carries the `workspace:manage_tunnels` scope. Nothing new should be built on the older Admin API route.

**Maintaining an existing integration.** The Admin API's List Tunnels endpoint, `GET /v1/organizations/tunnels`, lists the tunnels of the caller's organization. It is deprecated: `/v1/tunnels` supersedes it, and it will be removed once a migration window ends. Until then, code that already calls it keeps working with the earlier beta header, `mcp-tunnels-2026-05-19`, and the `org:manage_tunnels` scope.

| | Deprecated route | Replacement |
|---|---|---|
| API | Admin API | Claude API |
| Path | `/v1/organizations/tunnels` | `/v1/tunnels` |
| `anthropic-beta` value | `mcp-tunnels-2026-05-19` | `mcp-tunnels-2026-06-22` |
| Scope | `org:manage_tunnels` | `workspace:manage_tunnels`, on a WIF token |
| Intended for | Existing integrations, during the migration window only | New integrations |

A request to the deprecated route is easy to recognize in a codebase:

```bash
curl https://api.anthropic.com/v1/organizations/tunnels \
    -H 'anthropic-version: 2026-10-21' \
    -H 'anthropic-beta: mcp-tunnels-2026-05-19' \
    -H "Authorization: Bearer $ANTHROPIC_API_KEY"
```

Moving such a call to the replacement changes three things together: the path becomes `/v1/tunnels`, the beta header becomes `mcp-tunnels-2026-06-22`, and the credential becomes a WIF token scoped to `workspace:manage_tunnels`.